A developer of an inventory dashboard has written a timer that asks her Model Context Protocol (MCP) server for fresh stock levels over and over. A colleague suggests keeping a connection open all day instead. She would rather have the server speak up when something new arrives.

The charter of the MCP Tasks and Events Working Group describes her two options as the way clients learn about server-side updates today: polling, or holding an SSE (server-sent events) connection open. It says the group will specify a standardized callback mechanism, webhooks or similar, that lets servers push notifications when new data is available. That mechanism is to carry defined ordering guarantees that hold across all transports. The charter states this as the group's mission, so for the actual design she should read SEP-3415: Events Extension, the group's events specification, and the `modelcontextprotocol/ext-events` repository.